**If I mark a tool result as an error, does Claude just give up on the task?**

It has several ways forward. On the Claude API, a `tool_result` block with `is_error: true` delivers both the flag and your error text. Claude reads that text and can retry with corrected input, ask the user for clarification, or explain the limitation.

Anthropic's "Build a tool-using agent" tutorial shows this with `claude-opus-5-6`. The user asks for an all-hands with 15 attendees, and the calendar tool fails with "Too many attendees (max 10)". The expected reply from `claude-opus-5-6` is:

```text
I tried to schedule the all-hands but the calendar only allows 10 attendees per event. I can split this into two sessions, or you can let me know which 10 people to prioritize.
```

That reply explains the limit and asks the user to choose.